The `claude_code.hook` span and content-bearing span attributes come from a Claude Code beta feature called detailed beta tracing. Two environment variables enable it together: `BETA_TRACING_ENDPOINT` holds an OTLP/HTTP collector endpoint, and `ENABLE_BETA_TRACING_DETAILED` holds `1`. If the extra data doesn't show up, check where the variables were defined, because project settings and local settings have no effect on either one. Check the session type too: an interactive CLI session needs the organization to be on the beta's allowlist.